`"injection_location": {"header": True}` in the `auth` dictionary makes a Claude Managed Agents (beta) environment variable credential header-only when it is created with the Python SDK. The response always reports both `header` and `body` with their resolved values, which can be read once `auth.type` is confirmed to be `"environment_variable"`.

```python
env_credential = client.beta.vaults.credentials.create(
    vault_id=vault.id,
    display_name="Notion API key for sandbox",
    auth={
        "type": "environment_variable",
        "secret_name": "NOTION_API_KEY",
        "secret_value": "ntn_your-secret-here",
        "networking": {
            "type": "limited",
            "allowed_hosts": ["api.notion.com"],
        },
        "injection_location": {"header": True},
    },
)
if env_credential.auth.type == "environment_variable":
    location = env_credential.auth.injection_location
    print(f"header: {location.header}, body: {location.body}")  # header: True, body: False
```